Marta builds a feedback dashboard for a furniture retailer. She asks Claude to "reply in JSON" and then trims the reply with string functions before loading it. Tool use on the Claude API fits her need better. She defines a custom tool, and its `input_schema` describes the object she wants back. Claude's call to that tool carries the data in that shape, ready to parse and use in her application.

The Claude Cookbook recipe "Extracting structured JSON using Claude and tool use" (published April 3, 2024) shows the method in Python with `claude-haiku-5-5`, for sentiment analysis, text classification and characteristic extraction. Marta's version begins like this:

```python
tools = [
    {
        "name": "print_feedback",
        "description": "Prints the main complaint in a customer review.",
        "input_schema": {
            "type": "object",
            "properties": {
                "complaint": {"type": "string", "description": "The main complaint."},
            },
            "required": ["complaint"],
        },
    }
]
```

She passes `tools=tools` to `client.messages.create` and reads the result from the `tool_use` block's `input`.